Making the call on each case and handling negotiation are the duties that a team keeps in one middle-office function of Anthropic's operating model for financial firms. First-pass reviews and the preparation of alert cases go to Claude. Anthropic's guide "The AI investment firm" draws this line for the seat it calls compliance and legal.